**We have an older service on the Python Agent SDK where errors reported by Claude Code arrive as a generic `Exception`. A newer project gets `ResultError` for the same failure. What's different?**

Compare the installed versions of the `claude-agent-sdk` package. Before version 0.2.140, when the Claude Code CLI reported an error result and then exited, the Python Claude Agent SDK raised that as a plain `Exception`, not as a `ResultError`.

From 0.2.140 on, the same situation raises `ResultError`, which subclasses `ProcessError` and exposes the full error result in its `data` attribute. If the older service is on a version below 0.2.140, error handling written around `ResultError` won't match what it raises for these exits.